Matt Benyo, Director of AI Initiatives at Jamf, described the Claude Cowork skill his company built from its performance review spreadsheet. He said: "What would have required a team of engineers building a custom React app, Claude Cowork delivered in 45 minutes. And it's more adaptive than anything we would have built." His comment appears in Anthropic's Claude Cowork deployment guide.